**I found the full EFS CloudFormation template on Anthropic's docs site. Can I save it and deploy that to skip a step?**

No. The published copy of the Enterprise Frontier Safeguards (EFS) storage template exists so you can review it, including each role's policy. It shows the placeholder `o-xxxxxxxxxx` where Anthropic's AWS organization ID belongs, so a setup built from it fails **Test setup** in the Claude Console. Its header does explain how to deploy, but those instructions are meant for the real file. Get the template from the Claude Console, in the **Connect storage** dialog box's Create in AWS step, and deploy that file exactly as it comes, without modifying it.